Before rolling out a new connection to his colleagues, a legal technology administrator at a multinational consumer goods group wants to know whether Claude could look up the basic reference lists his team keeps in Brightflag: departments, company entities, geographies, people and suppliers. The Brightflag plugin for Claude, in the Claude marketplace, provides listing tools with matching names, along with a tool named `resolve_filter_name`:

```
list_departments
list_entities
list_geos
list_users
list_vendors
resolve_filter_name
```

The five `list_` tools shown here are named for departments, entities, geos, users and vendors. `resolve_filter_name` is the only tool in the plugin whose name starts with `resolve_`; the rest begin with `get_`, `list_` or `search_`. All of them are part of a plugin that connects Claude to Brightflag so users can interact with matter, vendor and spend data within Claude.